# Test plan: a TypeScript app on the Claude API after the October 2026 changes

The app sends long documents to the Messages API on the first-party Claude API and also runs Claude Managed Agents sessions. This release adopts TypeScript SDK 1.0.0.

**T1. Default API version.** TypeScript SDK 1.0.0 shipped on October 21, 2026, the day API version `2026-10-21` was released, and it sends that version by default. Expected: outgoing requests carry `2026-10-21`. Deployment scripts that use the `ant` CLI get the same default from version 2.0.0.

**T2. SDK breaking changes.** The October 21 SDK and CLI versions also contain breaking changes that do not depend on the API version. Run the whole suite, because a failure may come from the SDK itself and not from the new version.

**T3. License inventory.** Expected entry: Apache 2.0. These releases replaced the MIT License.

**T4. Request size.** Send a 100 MB request to the Messages API and to the Token Counting API. On October 28, 2026 the maximum for both went from 32 MB to 128 MB on the first-party Claude API, so size should not cause a rejection. The increase was announced for that platform, so this result says nothing about cloud platforms.

**T5. Web fetch off, Messages API.** Since October 20, 2026, an organization admin can disable web fetch, the URL retrieval tool, on the **Capabilities** page of the Claude Console. In a test organization with it disabled, send a request that includes the tool. Expected: a 400 error.

**T6. Web fetch off, Managed Agents.** Under the same setting, have an agent call `web_fetch`. Expected: the call returns an error result to the agent, which differs from the 400 in T5.